**Q: I'm new to Claude Managed Agents and want my agent to start workflow runs. Is there some beta flag I have to send, maybe one just for workflows?**

You do need a beta header, and only one is listed as required for dynamic workflows and workflow runs. Its value is named for Managed Agents:

```
managed-agents-2026-04-01
```

Dynamic workflows is the beta feature that lets an agent write a workflow, a program that runs many agents and combines their output. A workflow run is one execution of such a program. Separately from the header, the `workflows` setting in the agent's `multiagent` block turns the feature on or off. The feature is in beta on the Claude API, Claude Platform on AWS, and Claude Models on Google Cloud (Anthropic managed).